**Q: If AWS staff are running equipment in our building, do we get any say in who those people are? And does the thing plug into what we already have on AWS, or is it an island?**

A: Customers do get a say. In Claude via AWS AI Factories, which runs Claude in the customer's own data center, AWS deploys and operates the AI infrastructure. The nationality and security clearance of the operators are agreed jointly by the customer and AWS, so neither party sets them alone. On the second point, Anthropic says that once the AI Factory is live, it connects to the AWS services, tools, and data pipelines the customer already uses.